Runtime paths in Claude for commerce, Anthropic's open-source blueprint for shopping and merchant agents, determine which platforms an agent can use. There are three paths:

* **Messages API runtime:** the Claude API, Amazon Bedrock, Claude Models on Google Cloud (Google managed), Microsoft Foundry, or your own gateway.
* **Claude Agent SDK runtime:** the same five options as the Messages API runtime.
* **Claude Managed Agents:** the Claude API.

The platform list therefore belongs to the path you pick, not to the blueprint as a whole.